**Review: settings proposed for the JSON on the Enterprise Admin Console's Claude Code page**

An admin is retiring `managed-settings.json` and proposes to copy these entries into the console's JSON, which Claude Code in the terminal and in VS Code applies to signed-in developers:

```text
permissions.deny
permissions.allow
skillOverrides
requiredMinimumVersion
cleanupPeriodDays
allowManagedPermissionRulesOnly
autoMode
HTTPS_PROXY
```

**`permissions.deny`: approved.** It is a restriction, and restrictions belong in this JSON.

**`permissions.allow` and `skillOverrides`: take them out.** The console can't set allow rules, `skillOverrides`, `agent`, or the default permission mode. If the team needs them, keep managed settings on the computer beside the console. On Claude Code 2.1.337 or later, the computer's values for these remain in force after the developer signs in.

**`requiredMinimumVersion` and `cleanupPeriodDays`: take them out.** Along with `allowedProviders`, they have no place in the console and need managed settings on the computer. As a general check, compare each entry with the JSON's list of supported settings, since Claude Code ignores whatever isn't listed.

**`allowManagedPermissionRulesOnly` and `autoMode`: take them out.** Claude Code ignores both in the JSON, and it does the same with `sandbox.filesystem.allowManagedReadPathsOnly`. They work only as managed settings on the computer. The **Auto mode rules** field on the **Capabilities** page is no substitute for the `autoMode` deny rules here: it governs tasks and Code sessions in Claude Desktop, and it doesn't reach Claude Code in the terminal or in VS Code.

**`HTTPS_PROXY`: hand it to developers.** The console can't set proxy or certificate variables. Ask each developer to set `HTTPS_PROXY`, or `NODE_EXTRA_CA_CERTS` for a certificate, in their shell or their own settings file.